`profile = "research"` ties an aliased Anthropic Terraform provider block to the `research` login and nothing else, while a block without `profile` takes what the environment provides: for example, a federation profile in `ANTHROPIC_PROFILE` or the active `ant auth login` profile. Together they form a two-identity configuration for the Claude API, and each further identity would get its own aliased block.

```hcl
provider "anthropic" {
  organization_id = var.organization_id
}

provider "anthropic" {
  alias           = "research"
  organization_id = var.research_organization_id
  profile         = "research"
}
```